**Q: I opened some files in Anthropic's Bio-Research plugin and keep seeing words with two tildes in front, like `~~literature`. What are those?**

They are placeholders. In the Bio-Research plugin, which lives in the `bio-research` folder of the anthropics/knowledge-work-plugins GitHub repository, plugin files write `~~category` to stand for whatever tool you have connected in that category. A connected tool here is one reached through an MCP server, the integration that links the plugin to a data source or tool. So `~~literature` names a kind of tool rather than one product. It might mean PubMed, it might mean bioRxiv, or it might mean any other literature source that has an MCP server. Other placeholders, such as `~~clinical trials` and `~~chemical database`, follow the same pattern.